An editor named Oskar posted a link to his style-check plugin in the newsroom chat. Two reporters opened it without trouble, and a third couldn't open it at all.

The link came from **Copy link** in the Claude plugin's share dialog, on a Team or Enterprise plan. That button copies a link to the plugin's page, which only people the plugin has been shared with can open. Oskar had added the first two reporters and not the third, so he needs to select **Share** and add her by name or email address.

The button behaves differently after publishing. When a published copy of the plugin is available to everyone in the organization, **Copy link** copies a link to that copy instead, and anyone in the organization can open it.